A pie chart of browsers used by a toy manufacturer's staff has a slice labeled `UNKNOWN`, and every row behind it shows the same all-zero network address. The rows are sign-ins and sign-outs by outside designers.

These are placeholders from the Compliance API Activity Feed. Account-level activities belong to a member's account and have a `null` `organization_id`. When one was recorded for a member on a domain that the parent organization hasn't verified, `ip_address` comes back as `0.0.0.0` and `user_agent` as `UNKNOWN`. For `claude_user_settings_updated`, every `previous_value` and `current_value` is `null`.

The chart can exclude those rows. Verifying the designers' domain restores most of the details, which may not mean all of them. Before doing so, the developer checks the SSO policy: if the parent organization requires SSO, everyone on the newly verified domain must sign in with it.